A `message_delta` field is applied during stream accumulation in the Claude SDKs only when it is present. If a key is omitted, the earlier value is kept. If a key is present, it replaces the earlier value, even when the new value is an empty list. A usage counter that is `null` counts as omitted. The CLAUDE.md file of anthropics/anthropic-sdk-typescript states this among the rules the SDKs share.